**Q: The pane in Claude Code Desktop says "The simulator isn't available while the full VM sandbox is required." I assumed org policies only block Claude and I could still tap around myself. Why can't I?**

Some policies do work that way, such as the `disableMobileSimulatorTools` managed setting, which leaves the pane usable for your own taps. This one is different. The message means your organization set the `requireCoworkFullVmSandbox` policy key, which disables both the iOS Simulator pane and Claude's simulator tools.

Both stay disabled until your administrator removes the key, so that's who to ask. The iOS Simulator pane is a public beta feature of Claude Code Desktop on macOS.